`initial_events`, the array of events sent when a Claude Managed Agents (beta) session is created, comes with these rejection cases for the create request:

| Condition | Status |
| --- | --- |
| More than one `user.define_outcome` event | 400 |
| A `user.define_outcome` event without a `rubric` | 400 |
| More than 100 file-sourced `document` content blocks across the whole list | 400 |
| A request body over 32 MB | 413 |

The limit of 100 file-sourced `document` blocks is counted over the entire list of events.